Omar has just installed Debian 12 from scratch and wants the Claude desktop app to stay current without his checking for new versions. His first setup command stops with `command not found`.

For the Claude desktop app on Linux, which is in beta, the way to get this is Anthropic's apt repository. Installing from it means updates arrive through the system's regular package updates.

Adding the repository uses two tools: `curl` downloads Anthropic's signing key, and `gpg` verifies it. Fresh Debian and Ubuntu installations may not include them, which explains Omar's error. If either command reports `command not found`, one line installs both:

```bash
sudo apt install curl gnupg
```

The package that provides `gpg` in that command is named `gnupg`. With both tools present, Omar downloads and verifies the key, registers the repository, and installs `claude-desktop`.